To keep Claude Code's file tools from reading anything beyond the working directories, whichever permission mode is active, use `permissions.blockReadsOutsideWorkingDirectories` in a user, project, local, or managed settings file. Carving out exceptions for particular folders or files works differently. The exemption has to arrive by the `--settings` flag, the `settings` option of the Agent SDK, or the SDK method `applyFlagSettings()`, because the key for it, `permissions.blockReadsExemptPaths`, is host only and takes effect through no other route.